**Case study: sorting a market-research agent's tools for migration**

A team runs a market-research agent on a custom Messages API loop. The agent searches the web, writes analysis scripts, saves files, and looks up products in the team's own catalog. The team plans a move to Claude Managed Agents (beta), which swaps a hand-written loop for managed infrastructure and accepts migrations from Messages API loops as well as from the Claude Agent SDK. They review each capability in turn.

**Scripts and files.** The team currently provisions a sandbox for the code that the agent generates. After the move, the session sandbox takes care of code execution, file operations, and bash.

**Tool dispatch.** Today's loop walks through `tool_use` content blocks, runs every tool, and replies with `tool_result` messages. Built-in tools will run in the sandbox automatically, so that code is no longer needed for them.

**Catalog lookup.** This is a custom tool. The team declares it with JSON Schema, and their client executes it whenever an `agent.custom_tool_use` event arrives instead of inside a request loop.

**Web search and fetch.** Each request now sends `allowed_domains` and `max_content_tokens`. Those fields keep their names, as do `blocked_domains` and `user_location`. The team will set them a single time, on the `web_search` and `web_fetch` entries in the `configs` array of the agent toolset.

**Gaps.** The existing requests also set `max_uses` and `citations`. Neither field is available for these tools in Managed Agents, and `cache_control` is unavailable too.